**`slack_grid_channel` setting source in Claude Tag**

`type: "slack_grid_channel"` appears in Claude Tag's `sources` object, the record of where each setting comes from in the beta Claude API. It means the value comes from the addressed channel as that channel is set up under another workspace of its Slack Enterprise Grid. The entry's `slack` field holds Slack's own identifiers for the channel under that other workspace. A channel shared across the Grid keeps one Slack channel identifier in every workspace that sees it.